`/mnt/session/outputs` does not exist in self-hosted sandboxes for Claude Managed Agents (beta). On Anthropic's cloud sandboxes, the session's system prompt instructs the agent to copy final deliverables into that directory. For self-hosted environments the system prompt omits the instruction. Final deliverables therefore remain wherever the agent wrote them, which is typically under the working directory, and the self-hosted worker does not upload them.